In-app AWS sign-in for Amazon Bedrock in Claude Desktop on 3P (third-party inference) has to be told which AWS account is assigned to users in IAM Identity Center. The account is identified by its 12-digit ID, such as `123456789012`, entered as a string. In a managed configuration, that ID is the value of `inferenceBedrockSsoAccountId`, a key the app has supported since version 1.6259.0.